**I have a rough idea for a Zoom app and no clue how to turn it into an actual project plan. Is there a Claude skill for that?**

Yes. The partner-built Zoom plugin in Anthropic's knowledge-work-plugins GitHub repository includes a skill called plan-zoom-integration. A skill here is a SKILL.md file of instructions for Claude, and this one lives at `partner-built/zoom-plugin/skills/plan-zoom-integration/SKILL.md`. Its job is to take a Zoom integration idea and turn it into an implementation plan covering architecture, auth, and delivery milestones. The skill's description says to use it when you need a practical build plan, a phased delivery sequence, a risk list, and a recommendation for the next step.